**Q: OpenArt just has video models, right?**

It has more than that. Although OpenArt is presented on the Claude Marketplace as an AI video agent, it gives access to four kinds of models: image, video, audio and 3D. All four are available in one workspace. The listing describes these models as "cutting-edge" and groups them under the heading "Use the leading models", and both descriptions are OpenArt's own listing language.